**An agent's own decision can cost you a clean rollback**

Nobody has to request a workflow for one to start on self-hosted Claude Managed Agents 0.20.0, and after any run has happened, rolling back means restoring a backup and losing later writes. Agents of `multiagent` type `multiagent_20261001` can launch such runs, each with as many as 1,000 agents. Operators who accept that should cap spending per run. Those still undecided about 0.20.0 should switch off the feature, dynamic workflows, which that release enabled by default, by setting `workflows.enabled` to `false`.